**Claude Opus 5 and multiagent coordination**

Claude Opus 5 coordinates teams of subagents well. Subagents are additional agents to which the model delegates parts of a task. It is effective with writer-verifier patterns, in which one agent writes and another checks the result, and there are few cases of agents overwriting each other's work. For cost-sensitive workloads, cap how much Claude Opus 5 delegates.